**What if our managed settings file leaves out `forceLoginMethod` but we did set it at claude.ai? Does Claude Code just drop it?**

It isn't dropped. For `forceLoginOrgUUID`, and for `forceLoginMethod` set to `"claudeai"` or `"console"`, the value in remote settings applies when the MDM policy or managed settings file omits the key. Settings from the claude.ai admin console are remote settings. If the policy or file does set the key, Claude Code uses that value instead.

```json
{
  "forceLoginMethod": "claudeai"
}
```

Until every client runs Claude Code v2.1.299 or later, set these keys in server-managed settings from claude.ai in addition to the policy or file. The fallback doesn't extend to the gateway login keys or `allowedAdminConsoleOrgUUIDs`.